`aws-external-anthropic:CallWithBearerToken` is the IAM action that lets a principal use API key authentication on Claude Platform on AWS. For a short-term API key (a time-limited token generated from AWS credentials), the principal whose credentials generate the token needs this action. It also needs the same permissions as principals that sign requests with SigV4 (AWS Signature Version 4), including `aws-external-anthropic:CreateInference` on the workspace, `sts:GetWebIdentityToken` and `sts:TagGetWebIdentityToken`.